Creating a session and then sending it a rubric-graded goal costs two requests on Claude Managed Agents (beta), and the second can be avoided. Put the `user.define_outcome` event into the create call's `initial_events` array, where its usual rules still apply, including the required `rubric`. Do not queue several goals this way: more than one `user.define_outcome` in `initial_events` causes a 400 for the entire create request.